Exit code 2 from a Claude Code `PreToolUse` hook script blocks the tool call. A release-gate script can use it to fail closed, meaning that the release is refused when the script's own tooling breaks:

```bash
jq=/usr/bin/jq   # absolute path, so a jq earlier on PATH is never used
fail() {   # exit code 2 blocks the call
  echo "Release gate: jq failed, so this release is blocked. Tell the platform team." >&2
  exit 2
}
input=$(cat)
tool=$("$jq" -r '.tool_name' <<<"$input") || fail
```

If `jq` is missing or exits with an error, `fail` writes its message to stderr and the call is blocked.